**I run Claude Code under WSL2 and want to turn on `allowAllUnixSockets`. That only affects Unix sockets inside Linux, doesn't it?**

It reaches further than the name suggests. Setting `sandbox.network.allowAllUnixSockets` to `true` opens every Unix socket to sandboxed commands, including the Docker socket, which can give control of the host. Two more effects come with it:

- On Linux and WSL2, sandboxed commands can also connect to VM sockets, the `AF_VSOCK` address family.
- On WSL2, the interop socket is reopened. That socket launches Windows binaries such as `cmd.exe` and `powershell.exe`.

The default is `false`. The per-path list `allowUnixSockets` is no substitute on WSL2, because Claude Code ignores it on both Linux and WSL2.